**Q: I only check `text` blocks to decide whether my Claude agent said something this step. A reviewer flagged that. What am I missing?**

**A:** Progress updates. With thinking `display` set to `"updates"` (beta `thinking-display-updates-2026-08-18`), a `thinking` block with text is a message for the user, so it counts as speaking too. Empty blocks of either kind don't. The Python logic, shown for `claude-opus-5-6`:

```python
spoke = False
for block in response.content:
    match block.type:
        case "text" if block.text:
            spoke = True
        case "thinking" if block.thinking:
            spoke = True

if spoke:
    quiet_steps = reminders = 0
else:
    quiet_steps += 1
```

`quiet_steps` tracks consecutive silent steps and `reminders` tracks how many update requests you've sent. Once Claude speaks, both return to 0. A silent step adds one to `quiet_steps` only.